# Deciding whether to keep a subagent as a tool: four outcomes

Anthropic's single-agent-loop-kit is a reference implementation, not maintained, for moving a multi-agent system toward one agent loop. Step 4 of its skill, "Keep a subagent, called as a tool", replaces a handoff with a tool call: the subagent keeps its own context, and the main agent calls it and receives a structured result. The changed system is scored on the eval as a new variant and compared with the last variant that was kept. The step's Decide stage sorts that comparison into four outcomes. In all four, the skill has Claude recommend an action at the check-in, and the person makes the call.

| Outcome | What it looks like | Recommendation |
|---|---|---|
| Holds | The tool variant holds on the eval | Keep it |
| Unclear | Worse by a single rep (one repeated run) on a task that never calls the tool, with no cause in the trace | Run more reps, as "When a result is unclear" in `SKILL.md` describes |
| Worse | The tool variant scores worse | Read the traces first, then propose a fix |
| Still worse after a fix | The rerun has not recovered | Revert to the handoff |

Three of the outcomes carry follow-up work. When a variant holds and the person agrees to keep it, delete only what the old handoff alone used, and leave anything the new tool or another subagent still runs on. When a variant is worse, make the fix only if the person agrees, then rerun the eval as the next variant. When the recommendation is to revert, note in `PLAN.md` what the tool version lost on.